User profiles in the Anthropic Go SDK changed across three releases in September 2026. Version 1.69.0 (2026-09-01) added `external_user_onboarded_at` to beta user profiles and removed `relationship` in favor of `access_type`. Version 1.72.0 (2026-09-10) brought the `user-profiles-2026-09-04` beta value along with `external_user_details`. Version 1.73.0 (2026-09-15) then gave the user profiles methods a `workspace_id` parameter.